Pasting source files into prompts is how a solo developer of a recipe-planning app currently shows an agent her codebase, and each week the pasted bundle goes stale. She wants the agent to work on the project as it lives on GitHub.

Claude Managed Agents covers this with session resources. A session is one run of an existing agent in an environment, and a resource is something attached to that session. A GitHub repository can be such a resource, and it is supplied when the session is created. In the Java SDK the call sits under the beta namespace:

```java
var session = client.beta().sessions().create(SessionCreateParams.builder()
    .agent(agent.id())
    .environmentId(environment.id())
    .asyncTools(BetaManagedAgentsSessionAsyncToolsEnabledParams.builder().build())
    .addVaultId(vault.id())
    .addResource(BetaManagedAgentsGitHubRepositoryResourceParams.builder()
        .url("https://github.com/org/repo")
        .mountPath("/workspace/repo")
        .authorizationToken("ghp_your_github_token")
        .build())
    .build());
```

The agent must already exist. She creates it once during setup, stores its ID, and reuses that ID for every session. The vault passed here holds the GitHub MCP credential.